A deploy job at a museum audio-guide scriptwriter is set to reroute qualifying clients to a freshly prepared AWS account the moment the last test call to Claude succeeds. It also flips a banner in their dashboards saying requests are no longer stored.

Both actions need a manual gate. When a company offers zero data retention (ZDR) to its end customers on Amazon Bedrock, where ZDR applies to a whole AWS account, passing tests is not the final step. The sequence is:

1. Ask the Anthropic account team to confirm that ZDR is on.
2. After that confirmation, move eligible end customers' traffic into the account, with each customer's user profile ID in the request body.

End customers must not be told that ZDR applies any earlier, so the banner waits too. Ineligible customers and the company's own usage belong in a different account that isn't opted in.